**Transcribing only one part of an image**

Sometimes only a piece of a screenshot matters, such as the code inside a Stack Overflow answer. With Claude, that piece can be named in plain words. In a Claude Cookbook example using `claude-opus-5-5` and the Anthropic Python SDK, this text block accompanied the screenshot:

```python
{"type": "text", "text": "Transcribe the code in the answer. Only output the code."}
```

Nothing came back except the answer's code. Being able to state precisely what to extract, thanks to Claude's reasoning, is the benefit that Claude offers over traditional optical character recognition (OCR) systems.